**I'm new to dynamic workflows in Claude Managed Agents. The run names on my dashboard look chopped off partway through. Is my UI broken?**

Check the length first, because the platform itself shortens long text. In Managed Agents dynamic workflows (beta), the name of a workflow run (a job the agent starts to handle many pieces of work) is cut to 64 characters, and the names of the phases within a run are cut to 64 as well. Descriptions are cut to 256 characters. These limits are set by the server and can't be configured. A name that stops at 64 characters, or a description that stops at 256, matches the server's cut, so size your display fields for those lengths.